`Authorization` and `x-api-key` are the two headers in which the Claude API accepts a Developer API key on a direct HTTP request. In `Authorization`, the key follows the word `Bearer`, as in `Authorization: Bearer YOUR_API_KEY`. The `x-api-key` header is the legacy alternative. They are substitutes for one another, so a request should carry one of them and never the pair.